**Mapping coordinates on an image Claude read (Python Agent SDK)**

Coordinate mapping needs an image's size before and after resizing. The Python Agent SDK offers both in `dimensions`, an optional object within the `file` of an `"image"` result from the `Read` tool: `originalWidth` and `originalHeight` in pixels, then `displayWidth` and `displayHeight` after resizing. Each of the four is itself optional. The same `file` carries `base64` data, `originalSize` in bytes, and a MIME `type` of `image/jpeg`, `image/png`, `image/gif` or `image/webp`.

```python
# output is a Read output dict with type "image"
dims = output["file"].get("dimensions")
if dims:
    print(dims.get("originalWidth"), dims.get("displayWidth"))
```